The 1M-token context window of Claude Opus 5 holds roughly 555k words, or about 2.5M Unicode characters. Both estimates come from the current tokenizer, which arrived with Claude Opus 4.7. A higher figure of about 750k words per 1M tokens also exists, but it describes models from before that tokenizer and overstates what Claude Opus 5 can take in.